**I've been through our Okta settings and I'm stuck. When should I escalate to Claude Support, and what do they need from me?**

For an Okta SSO/SCIM email problem on an Enterprise plan or a Console organization using SCIM provisioning, contact Support in these cases:

- The SCIM and single sign-on (SSO) attributes appear identical, but people still can't access their seats.
- You need confirmation of the email Claude recorded during SCIM provisioning for specific people.
- You need help cleaning up ghost accounts (seats provisioned with the wrong email) or rogue free organizations.
- People hit an out-of-seats error despite available contracted seats.

Include your organization's domain, the affected person's email, and screenshots of your attribute mappings.